**Q: If Westlaw turns up almost nothing on an auto-renewal statute, I figure the SaaS review skill just has Claude fill in the rest from the web or from memory. True?**

That is what the skill forbids. The saas-msa-review skill in the commercial-legal plugin of anthropics/claude-for-legal has a rule called "No silent supplement." It applies when a query to the configured legal research tool, Westlaw or a firm platform, returns few or no results for a statutory override that might bear on the deal, such as an auto-renewal statute, a data-portability mandate or a consumer-protection rule. Claude is instructed to report what was found and stop, and not to fill the gap from web search or model knowledge without asking. A lawyer decides whether to accept lower-confidence sources.